**Q: I start Claude Code with `--effort high`, so all my subagents run at high too, right?**

Only some of them. A subagent or teammate that has no other effort level set follows the level you pick in the session or pass with `--effort` when it runs on the same model as the main conversation. If it runs on a different model, your session level doesn't apply to it.

To control a subagent's level, set `effort` in its definition, in the frontmatter of its markdown file. That level applies while the subagent runs, unless its invocation overrides it. If `CLAUDE_CODE_EFFORT_LEVEL` is set, that level applies instead, and a `maxEffortLevel` setting or an organization effort cap still limits it.